The Checkatrade plugin links Claude to a network of tradespeople that its marketplace listing calls "the UK's trusted network of vetted, reviewed tradespeople." The trades named in the listing are plumbers, electricians, builders, handymen, roofers, plasterers, carpenters and joiners, painters and decorators, tilers, kitchen and bathroom fitters, locksmiths, gardeners and landscapers, and Gas Safe registered heating engineers. The list is not exhaustive, since it closes with "many more trades."